An application that already sends its own requests to Claude can add browsing and leave its loop in place. The tool runner is optional for the browser toolset, a beta feature of the Anthropic SDKs for Python and TypeScript. Your code lists the driver among the request's `tools` and produces one answer per browser call that Claude makes. The answering method is `tool_result` in Python and `toolResult` in TypeScript, and it belongs to your driver, a subclass of `BetaAbstractBrowserToolset20260801`. Halting after the first failure in a turn becomes your code's job.

```typescript
const response = await client.beta.messages.create({
  model: "claude-opus-5-6",
  max_tokens: 1024,
  tools: [browser.toJSON()],
  messages
});
const result = await browser.toolResult(call);
```